Whichever browser actions a driver supports, Claude also needs to see the open tabs and what has changed since the last report. For that reason, every driver for the beta browser toolset (Anthropic Python and TypeScript SDKs) includes a state report beside its members. Anthropic's `MyBrowser` example, run with the tool runner and early start, pairs the report with just `navigate`, `screenshot` and `left_click`. The method is `browserState` in TypeScript and `_browser_state` in Python. In this shortened version, `tabs` stands for the tab entries and `self.backend` for your automation wrapper:

```python
def _browser_state(self, context: BetaToolsetCallContext) -> BetaBrowserState:
    return BetaBrowserState(tabs=tabs, state_changes=self.backend.drain_changes())
```